`cursor_position` is an action in the computer toolset of the Claude Messages API. It gets the current (x, y) pixel coordinate of the cursor. The input type for the action is `ComputerCursorPositionInput`, and a related type, `ComputerCursorPositionConfig`, holds the config overrides for `cursor_position`. A call to it is identified by these fields:

```text
name: "cursor_position"
toolset_name: "computer"
input: ComputerCursorPositionInput
```